**`ZOOM_MEETING_PASSWORD`**

`ZOOM_MEETING_PASSWORD` holds the meeting passcode for a Zoom Meeting SDK app. It is one of the standard `.env` keys in the Meeting SDK reference of the Zoom plugin for Claude, a partner-built plugin in Anthropic's knowledge-work-plugins repository, where its requirement is marked "Conditional". The passcode comes from the meeting invite details or from the Meetings API.